**How to get from discounted cash flows to a share price with the dcf-model skill**

Anthropic's dcf-model skill, part of the model-builder agent plugin in the anthropics/financial-services repository, lays out the following sequence for Claude when it turns a DCF forecast into an implied share price.

1. **Discount each projected year.** Multiply unlevered free cash flow (FCF) by that year's discount factor. In the skill's Year 1 illustration, $1,000 of FCF at a 10% weighted average cost of capital and period 0.5 has a factor of 0.9535, which gives a present value (PV) of about $954.
2. **Add up enterprise value.** The sum of the PVs of projected FCFs plus the PV of terminal value equals enterprise value.
3. **Work out net debt.** It equals total debt minus cash and equivalents. A positive figure is subtracted from enterprise value and lowers equity value. A negative figure is net cash, which is added and raises equity value.
4. **Make other adjustments where they apply.** The skill lists minority interests, pension liabilities and operating lease obligations.
5. **Divide by diluted shares outstanding.** The diluted count includes options, RSUs and convertible securities, and the quotient is the implied price per share.
6. **Compare with the market.** Implied Return = (Implied Price / Current Price) − 1.

The repository states that its outputs are draft analyst work for review by a qualified professional and are not investment advice.